**Q: I always assumed the ALL Accor plugin for Claude only covered a few hundred budget hotels. Am I right about that?**

No, the stated coverage is much wider. According to its Claude marketplace listing, the ALL Accor plugin lets users discover, compare and book rooms among 5,700+ Accor hotels and residences in 110+ countries. The range is not limited to budget stays either: the listing describes it as running "from smart economy to exceptional luxury". Note that the figure of 5,700+ counts residences as well as hotels, and that both numbers are the listing's own claims.